The author of a houseplant care bot has a lookup function ready for Claude to call, yet can't work out which client method accepts it or whether it needs converting first.

In the Anthropic Python SDK, the tool runner, a helper that handles tool calls automatically, sits in the beta namespace: `client.beta.messages.tool_runner(...)`. It takes `max_tokens`, `model`, `messages` and `tools`. A function decorated with `@beta_tool` goes straight into the `tools` list, because the decorator builds its schema from the signature and docstring.

```python
from anthropic import Anthropic, beta_tool

client = Anthropic()


@beta_tool
def get_watering_days(plant: str) -> str:
    """Get the days between waterings.

    Args:
        plant: The plant's common name
    Returns:
        The number of days, as text.
    """
    return "7"


runner = client.beta.messages.tool_runner(
    max_tokens=1024,
    model="claude-opus-5-6",
    tools=[get_watering_days],
    messages=[{"role": "user", "content": "How often do I water a pothos?"}],
)
for message in runner:
    print(message)
```